Counting Claude Code tool failures by type needs a field that stays a category regardless of logging settings. The `error` attribute on `claude_code.tool.execution` doesn't: it starts as a category like `ShellError` or `Error:ENOENT` but turns into the complete message under `OTEL_LOG_TOOL_DETAILS`. The stable choice is `error_class`, present from v2.1.268, which writes `Error:ENOENT` as `Error_ENOENT` by swapping anything outside letters, digits and underscores for `_`. Whether the call failed at all is shown by `success`, `true` or `false`, on this span of the beta OpenTelemetry traces.